`managed_auth_distinct_user_count` (users on Enterprise Managed Auth, an organization-managed credential) and `individual_auth_distinct_user_count` (users on their own credential) are independent counts in Get Connector Usage results, and they do not partition a connector's users. Someone whose requests that day used both kinds of credential is counted in both fields. Someone whose requests used no stored credential is counted in neither. The fields come from `GET /v1/organizations/analytics/connectors`, a beta Claude API endpoint open to Claude Enterprise organizations with a `read:analytics` key.